A translation agency gives every freelance project manager a separate credential store for its Slack-connected agent. To remember whose store is whose, the developer has been squeezing IDs into the label, producing names like "Alice / usr_abc123".

Claude Managed Agents vaults, the containers for MCP server credentials, accept metadata, which suits this better. In the Anthropic Java SDK (beta namespace), each entry goes on `VaultCreateParams.Metadata.builder()` through `putAdditionalProperty(key, value)`. The value is wrapped with `JsonValue.from(...)`, imported from `com.anthropic.core.JsonValue`.

```java
import com.anthropic.core.JsonValue;
import com.anthropic.models.beta.vaults.VaultCreateParams;

var vault = client.beta().vaults().create(VaultCreateParams.builder()
    .displayName("Alice")
    .metadata(VaultCreateParams.Metadata.builder()
        .putAdditionalProperty("external_user_id", JsonValue.from("usr_abc123"))
        .build())
    .build());
```

The display name stays a plain name, while the `external_user_id` entry links the vault to the user ID in the agency's own system.